`server_timeout_minutes` limits a single request, and the same is true of `max_tokens` and of the `max_uses` setting on a server tool. None of the three bounds an entire turn under the Claude API's beta Resumable Messages feature, where one turn can involve several billed requests. Code that resumes every pause should keep a running total of `usage` over those requests and stop once the total reaches a limit that the developer has chosen for the turn.